Two questions, one before creating and one before the first save, are what a task in Manual mode puts to the user in a third-party (3P) Claude Desktop deployment, and later saves go through without another prompt. A scheduled task skips the questions for both creating and saving. These rules cover slide decks and designs, and they were introduced on 2026-12-22 with v19.56994.1.